When several people bring Claude Tag into a shared Slack direct message, the organization's usage balance pays for the work, and Claude uses service accounts of its own to do it. That spending counts against the same organization-wide spend limit as work in channels. Each such conversation is also held to the **Default spend limit**, the amount that applies to channels without a limit of their own. Slack conversations of this kind are called group DMs.